Behind an egress proxy that intercepts TLS, NVIDIA OpenShell sees no requests, so limits on method and path are not enforced. A proof would not reveal this, since it only compares two policy files. Anthropic's `openshell-policy` quickstart therefore includes one test aimed at the host: a throwaway sandbox issues four requests (a read, a write, one to a different host and one from a different program), and OpenShell's own decision is sought for each. The command is:

```sh
make enforce-check
```